Six official registries, Légifrance, EUR-Lex, BOE, RIS, the Bundesgerichtshof and the European Court of Human Rights, appear by name in the Claude marketplace listing of a legal database plugin, along with "180+ more." The plugin is Legal Data Hunter, which claims that its documents are ingested directly from these registries.